**Q: Hobby project, tiny budget! What's the bargain option among current Claude models, and what are its limits?**

A: Claude Haiku 5.5. Next to Claude Fable 5.2, Opus 5.6 and Sonnet 5.6, it has the lowest price and the Fastest comparative latency rating. Pricing runs from $0.10 for input and $0.50 for output per million tokens, and "from" marks those as starting prices.

Its size limits equal those of the other three: 1M tokens of context and 128K tokens of max output. Effort defaults to `medium` on the Claude API, and the reliable knowledge cutoff is June 2026. Haiku 5.5 has adaptive thinking, where the model decides how much to think, though unlike the other three it isn't marked as always on.